Task design, harness design, metrics hygiene, grader design and the ability to detect the change being tested are the checks a healthy eval for a Claude app passes. They play three roles. During construction they are requirements that the runner, grader and case set meet by default. For an existing eval they are the verification to run. Before the first full paid pass they are applied once more to what was built.